**Q: Python snippet for mapping a Claude point back onto the original image?**

Clamp first, then scale. Coordinates from the Claude API refer to the image after downscaling, so limit x and y to the resized width and height before multiplying by the ratio of original to resized size.

```python
def to_original(x, y, original_width, original_height, resized_width, resized_height):
    x = min(max(x, 0), resized_width)
    y = min(max(y, 0), resized_height)
    return (x * original_width / resized_width,
            y * original_height / resized_height)
```

As a check, a 1920x1080 screenshot is resized to 1456x819 on the standard tier (all models other than Claude 4.7 and later). A returned point of (728, 273) maps to (960, 360) in the original. Compute the resized size from the limits of the model you called, and use the size before Claude's padding.